**From a pile of vectors to the index of the best match**

The goal at the end of a Voyage AI search in Python is a single number: the position of the most relevant document. With `doc_embds` holding the document vectors and `query_embd` holding the query vector, both from `voyage-4`, two calls produce it:

```python
import numpy as np

similarities = np.dot(doc_embds, query_embd)
best_index = np.argmax(similarities)
```

A developer who wanted cosine similarity already has it. Voyage AI embeddings come normalized to length 1, and under that condition the dot product and cosine similarity are the same value. The scoring function is therefore just `np.dot`, with `np.argmax` selecting the winner.